# The working directory of a headersHelper command in Claude Code

Claude Code can connect to remote MCP (Model Context Protocol) servers that need headers generated at connection time. The server's `headersHelper` setting names a shell command, and Claude Code merges the JSON that command prints into the headers it sends. A relative path in the command resolves against a working directory, and Claude Code chooses that directory from the configuration that declares the server.

There are four cases.

| Where the server is configured | Where the helper runs |
| :- | :- |
| A plugin | The plugin's root directory |
| A project `.mcp.json`, or local scope | The project directory the server is declared in |
| An agent file in your project, the SDK's `mcpServers` option or `setMcpServers()` method, or `--mcp-config` | The session's primary working directory, until Claude enters a worktree mid-session |
| User scope, managed MCP, a claude.ai connector, or an agent file from outside your project, including one from an `--add-dir` directory | Your configuration directory: `~/.claude`, unless you set `CLAUDE_CONFIG_DIR` |

The third row carries a warning. If your sessions enter worktrees, write the command with an absolute path.

The fourth row changed over time. Before v2.1.238, Claude Code ran the helpers of user-scope, managed and claude.ai connector servers, and of agent files from outside your project, from the directory you started it in.

Moving around during a session has limited effect. When Claude runs `cd` in Bash, the helper's directory stays where it was. The `/cd` command does move it, but only for servers that run from the session's primary working directory, which are the servers in the third row.